An administrator at a marketing agency wanted staff to approve an organization plugin's tool once at the start of their work in Claude Desktop rather than on every call. On machines running v1.21459.0 she changed the tool's permission, saw no rejection of the value, and still heard that prompts appeared each time.

Her configuration was valid. In Claude Desktop v1.21459.0 (2026-07-14), `orgPluginSettings[].tools.permission`, the managed setting for plugin tool permissions, began accepting a new value:

```json
"permission": "ask-session"
```

In that release, however, `ask-session` behaved exactly as `ask`, meaning a prompt on every use, because the once-per-session approval flow was not yet enabled. The repeated prompts on v1.21459.0 were therefore expected behavior and not a typo in her settings.